A `wait` call gets one of three treatments in Anthropic's example Python async tool loop for the Claude Messages API. Claude calls `wait` to pause for a slow tool's result. With no call running, the loop answers immediately. With another tool called in the same response, it answers every call immediately, since holding would delay that tool's first result. When `wait` is the only call and a call is running, the loop holds it until a running call finishes or the time limit passes, then sends the wait answer and the late results in one message.